**We switched Inference hooks from Allow the request to Block the request, and entries for failed checks stopped appearing in the Activity Feed. Bug?**

That's expected. The Activity Feed is your Claude Enterprise organization's audit trail for Inference hooks, and it records four kinds of activity: configuration changes, denials, circuit breaker trips, and requests that went ahead uninspected because no verdict could be obtained from your AI security server.

The fourth kind has a condition. It's written only while **Enforce verdicts** is on and **Mode** is **Allow the request**. With **Block the request** or **Shadow mode** selected, failed requests get no individual record, which explains the change you noticed.